A Model Context Protocol (MCP) Specification Enhancement Proposal (SEP) can be triaged and closed at the working group level, provided it falls within that working group's scope. Such a closure is not beyond challenge, because it can be appealed to the Core Maintainers. The role that holds this authority to triage and close in-scope SEPs is the working group lead, called the WG Lead.